Yuki enabled a setting so that scripts inside Claude Code cloud sessions could call the model with `claude -p`. One developer says it still doesn't work in his session, and Yuki has been rereading his script for clues.

The runner's log is the better place to look. The self-hosted runner executes sessions on your hosts in a self-hosted environment (public beta, Team and Enterprise plans). Its `--nested-model-access` flag, which requires Claude Code v2.1.327 or later, lets commands in a session call the model as the session's owner. When the runner doesn't open that access for a session, it logs `nested model access NOT OPENED` with the reason.

If Yuki mirrors logs to a file with `--log-file`, she can search it:

```bash
grep "nested model access NOT OPENED" /var/log/claude-runner.log
```

Without a log file, she checks the runner's stdout and stderr output.